"How to Roadmap with Decisions Rather Than Dates," the on-demand webinar featuring Imprint CTO Will Larson, lists small teams among its topics. The first item under "What you'll learn" reads: "How to empower small teams by reducing handoffs with AI discovery." This topic is one part of the session's discussion of running a roadmap constrained by decisions rather than dates.